A vague idea such as "We should do something about onboarding drop-off" is enough to start a feature spec in Anthropic's product-management plugin. Three other starting points are equally valid: a user request ("Users want to export their data as CSV"), a problem statement ("Enterprise customers keep asking for centralized auth") or just a feature name ("SSO support"). These four input types are listed in the first workflow step of the write-spec skill.